# Screen Share Events in the Zoom Video SDK for Web

The Zoom plugin is a partner-built Claude plugin kept in the anthropics/knowledge-work-plugins repository. Among its files is an events reference for the Zoom Video SDK for Web, which lists the events an application can subscribe to with `client.on`. Several of them report changes to a screen share's content, size, audio and permission.

When the person sharing moves to a different window or tab, the SDK fires `share-content-change`. Its payload holds a single field, a numeric `userId`. A change in the size of the shared content is a separate event, `share-content-dimension-change`, which supplies `width`, `height` and a `type`. The `type` is either `'received'` or `'sended'`, and the second value is spelled exactly that way.

```typescript
client.on('share-content-change', (payload: {
  userId: number;
}) => {});

client.on('share-content-dimension-change', (payload: {
  width: number;
  height: number;
  type: 'received' | 'sended';
}) => {});
```

Sound has its own event. `share-audio-change` fires when the share audio state changes, and its `state` is `'on'` or `'off'`.

Permission changes arrive through `share-privilege-change`, whose payload is `{ privilege: SharePrivilege }`. Chat has a parallel event, `chat-privilege-change`, but the field name differs: the chat payload uses `chatPrivilege`, typed `ChatPrivilege`, while the share payload uses plain `privilege`.

```typescript
client.on('share-privilege-change', (payload: {
  privilege: SharePrivilege;
}) => {});

client.on('chat-privilege-change', (payload: {
  chatPrivilege: ChatPrivilege;
}) => {});
```